Claude for iOS shows a logged-in user the email address of their Claude account. The user opens the app, opens the side menu, taps the gear or their initials at the bottom, and looks for the address under Settings. This helps people who signed up with Apple's Hide My Email and need their @privaterelay.appleid.com address to log in on another device.